For the span of time that a self-hosted worker serves a session with an attached memory store, the store's contents also live inside your sandbox. The worker syncs changes back to Anthropic, which hosts the store and its version history, then removes the local files when its work on the session ends. An exit that skips teardown leaves them in place. In Claude Managed Agents (beta), this working copy sits under `/mnt/memory/`.